**Q: What's the minimum I need inside `bootstrapOidc`? Our identity provider doesn't offer OIDC discovery.**

In Claude Desktop on 3P, `bootstrapOidc` describes the identity provider for the bootstrap sign-in. `clientId` is required: it is the OAuth client ID of the desktop app registration at your provider, a public client using PKCE.

For the endpoints, you set either an HTTPS `issuer` with OIDC discovery or the pair `authorizationUrl` and `tokenUrl`. Without discovery, use the pair, both HTTPS. These values are placeholders:

```json
{
  "clientId": "your-client-id",
  "authorizationUrl": "https://idp.example.com/authorize",
  "tokenUrl": "https://idp.example.com/token",
  "scopes": "scope-one scope-two"
}
```

`scopes` is space-separated, and the token's audience must match what your bootstrap server validates. In an MDM profile, write the whole object as one JSON string.